# How to subscribe to Claude Models on Google Cloud (Anthropic managed) and enable its services

This procedure covers the first two setup steps for Claude Models on Google Cloud (Anthropic managed). Subscribing takes permission to purchase in Google Cloud Marketplace on your billing account, and enabling takes permission to enable services on the project. The final setup step, which comes later, also needs an IAM role that opens the Claude Console; `roles/claude.admin` is the only predefined role that does.

## Subscribe

1. Go to Google Cloud Marketplace at `https://console.cloud.google.com/marketplace` and locate the **Claude Models on Google Cloud (Anthropic managed)** listing.
2. Click **Subscribe** and finish the purchase flow.
3. Go back to the listing and click **Manage on Console**. The Claude page in the Google Cloud console opens.

For later visits, open `https://console.cloud.google.com/agent-platform/claude-platform`, pick your project, and then pick **Anthropic managed**.

## Enable the services

With the `gcloud` CLI, one command turns on both services. Substitute your own project ID for `my-project-id`.

```bash
gcloud services enable claude.googleapis.com \
  anthropic-managed-claude.cloudpartnerservices.goog \
  --project=my-project-id
```

If you prefer the browser, both services can be enabled from the Claude page or from **APIs & Services**. Whichever route you take, each project needs this done only once.

## Confirm the result

List the enabled services on the same project:

```bash
gcloud services list --enabled --project=my-project-id
```

The step is complete when the output contains both `claude.googleapis.com` and `anthropic-managed-claude.cloudpartnerservices.goog`. From there, setup continues on the Claude page with the Anthropic organization.